To publish a Jotform survey or close it from Claude, a user of the Survey Builder plugin does not turn to `edit-survey`, which handles questions, order and design. Publication and the management of survey collection belong elsewhere in the plugin, together with sharing the checked respondent link. All of that falls under `share-survey`.